**Keeping a release in human hands**

An operations engineer has saved his production release steps as a Claude Code skill, a `SKILL.md` file of instructions. Claude Code can use skills automatically when they are relevant, and he doesn't want a release to begin because a conversation touched on shipping. So far his safeguard is a sentence in the instructions that says "only when I ask."

The frontmatter field `disable-model-invocation` handles this. Setting it to `true` in the YAML block at the top of the file prevents Claude from triggering the skill automatically:

```yaml
---
name: release
description: Release the service to production
disable-model-invocation: true
---
```

He can still run the skill by typing `/release`. The setting suits task skills such as deployments. He should check the YAML carefully, because a skill with invalid YAML can still load without limits such as `disable-model-invocation`.